`tools` and `mcp_servers` are two distinct optional arrays on the agent object in Claude Managed Agents. The `tools` array can hold three kinds of entries: the agent toolset, the MCP toolset and custom tools. The `mcp_servers` array holds the MCP server connections. Both are top-level fields of the agent, and an agent can be created without either one.